"Literally every skeptic in the company has changed" is how one executive summed up a year in which doubts about AI, held both by customers and by employees, gave way to the view that AI is here to stay. He added that his employer had been one of the very first customers of LLM (large language model) providers. The company is JetBrains, and the speaker, in an interview Anthropic published in August 2026, was its CTO Vladislav Tankov, then 10 years into his time there.